**When finding the card requires contacting the server first**

Pre-connection discovery loses much of its benefit if a Model Context Protocol (MCP) client must call a server's main endpoint just to learn where the server's description is. That was the drawback of announcing the location of an MCP Server Card (a static document describing a remote MCP server) through HTTP headers resembling Link headers. SEP-2127, the Final and now historical proposal created on 2026-01-21, calls this option header-based discovery and regards it as workable but dependent on that initial request.